**The `auth` body parameter of a vault credential**

`auth` is the required authentication configuration in the body of `POST /v1/vaults/{vault_id}/credentials`, the Claude API's beta endpoint for creating a credential in a vault. Its `type` field selects one of three credential kinds:

- `"mcp_oauth"`: an OAuth credential for an MCP (Model Context Protocol) server.
- `"static_bearer"`: a static bearer token sent to an MCP server.
- `"environment_variable"`: a secret substituted into the agent's outbound requests.

```json
{
  "auth": {
    "type": "static_bearer",
    "token": "YOUR_TOKEN",
    "mcp_server_url": "https://mcp.example.com"
  }
}
```